**Q: Which mods does claude-code-playground include? My understanding is that they're people's personal setups and not something officially recommended. Correct?**

That's correct. The Claude Code setups in the anthropics/claude-code-playground repository, mods included, are described as "personal setups shared as-is, not recommendations." Mods are plugins that change what Claude Code does or draw their own UI, and the `claude-code/mods/` folder holds three of them:

- `blast-radius` holds a risky shell command and shows what it would change.
- `replay-theater` steps through the file edits Claude made in the last turn.
- `token-weather` draws a live forecast of the context window above the prompt.

The Claude Code plugins documentation covers how to review a plugin before installing it.